The process-optimization skill in Anthropic's Operations plugin treats handoffs as one of five kinds of waste in a business process. Its "Identify Waste" step gives the reason in one line: "Each handoff is a potential point of failure or delay". Handoffs appear in that list beside waiting, rework, over-processing and manual work, and the skill's later "Design Future State" step includes the instruction to reduce handoffs.